Ten cents per million tokens is the rate at which Claude Code started counting Sonnet 5.5 cache reads on October 9, 2026, half of the previous $0.20. The $0.10 rate belongs to that model alone. Version 2.1.296 applied it in four places: the `/cost` command, the status line, the `--max-budget-usd` flag, and the cost figures that the SDK reports.